The MCP Server Evaluation Guide, included in Anthropic's mcp-builder skill (anthropics/skills repository), tells authors to include ambiguous questions in an evaluation. Such a question may be ambiguous, or it may require difficult decisions about which of the MCP server's tools to call. The aim is to force the LLM to potentially make mistakes or misinterpret. One condition applies: despite the ambiguity, there must still be a single verifiable answer.